Joining a Claude Platform organization as a user or a developer doesn't place someone in the additional workspaces that the organization has created. An admin has to add that person to each workspace. If the right workspace doesn't exist yet, the user or developer can't make it either, as that action is open only to an organization admin.